**Claude Opus 4.6 and Claude Opus 5: subagent tendencies**

Both Claude Opus 4.6 and Claude Opus 5 lean toward subagents, which are specialized agents that Claude delegates work to. In Claude Opus 4.6 the tendency is strong, and the model might spawn subagents where a simpler, direct approach would suffice. Code exploration is the standard example: a direct grep call can be faster and sufficient, yet the model may delegate. Claude Opus 5 likewise delegates more readily than prior models did.